**Last quarter I mapped every Claude Tag Bundle to its channels. Since then a team shared one channel with another workspace, and nobody edited any attachments. Does my map still hold?**

Recheck that channel. Sharing a Slack channel with another workspace changes which Bundles apply in it, so the earlier map may be out of date there. A Bundle is a named set of access, such as connectors and repositories.

The Claude Tag API (beta, Claude Enterprise organizations only) has no endpoint that lists the Bundles of one channel. Call List Bundles, list each Bundle's targets, and match the `slch_` and `slws_` IDs again. Targets show only channel and workspace attachments, so check claude.ai for access that the lists omit.